**Server-side compaction (Claude API)**

Server-side compaction is a beta feature of the Claude API, turned on with the beta header `compact-2026-09-04`. It replaces the older messages of a conversation with a summary that Claude writes. The summary is much shorter than the messages it stands in for. An AI agent's conversation has to fit in Claude's context window, so this swap frees room and lets the agent keep working on a long task. Afterward, Claude knows only what the summary says about the replaced messages.